**Am I right that Claude agents in Notion are limited to whatever skills Notion preinstalled?**

That's mistaken. The preloaded set, Claude's publicly available skills for making PowerPoints, PDFs and docs, is only one place skills come from. Notion product manager Eric Liu said in a Q&A with Anthropic that Notion has "a whole marketplace of skills" inside the product, and that it lets users bring in their own skills for their own Claude agent. So a person using External Agents, the Notion feature built on Claude Managed Agents, has the preloaded skills, the Notion marketplace and the option of supplying skills themselves.